**Will my event parser and error handlers survive a switch to self-hosted Claude Managed Agents?**
*We spent weeks on stream parsing against the hosted service, and I'd hate to throw it out.*

The formats they parse stay the same. A self-hosted Claude Managed Agents server uses the hosted service's routes, event stream, and error format, so the same SDK works against either deployment. The feature set is what differs. Before moving the app, check four groups: features that only self-hosted has, hosted features it lacks, features that behave differently, and features that stay off until a server setting enables them. Some features, web tools and fast mode among them, also depend on your inference provider, so check those against your provider too.